# Design note: handling responses from Update RBAC Group

An internal admin tool for a Claude Enterprise organization lets staff rename RBAC (role-based access control) Groups. It calls the Claude API's Update RBAC Group endpoint, `POST /v1/organizations/rbac_groups/{rbac_group_id}`, which belongs to the beta organization API and is available to Claude Enterprise organizations only. This note covers what the tool does with the reply.

## Success

The endpoint returns a `BetaRBACGroup` object. An example HTTP 200 body has seven fields:

| Field | Example value |
|---|---|
| `id` | `"rbac_group_012rppKaSVsmTo6NqRDXQXNF"` |
| `type` | `"rbac_group"` |
| `name` | `"Engineering"` |
| `role_ids` | `["rbac_role_016J8xVtKpDq3Wy9ZmN2hR4s"]` |
| `source_type` | `"direct"` |
| `created_at` | `"2024-10-30T23:58:27.427722Z"` |
| `updated_at` | `"2024-10-30T23:58:27.427722Z"` |

The tool replaces its stored copy of the group with this object. Records are keyed on `id` and never on `name`, because the API does not enforce unique names and several groups may share one. `role_ids` is stored as an array even when it holds a single ID. The tool hides the rename control for any group with source type `"scim"`, since groups provisioned by an identity provider cannot be modified via the API.

## Failure

The handler has two branches. The first reads `error.details.error_code` from the response body and matches `sandbox_egress_restricted`, the code that this endpoint can return with HTTP status 403. The second is a default branch for the Claude API's general HTTP errors, which any method can return. Both branches leave the stored record unchanged and show the status to the user.